A transcription company's organization already has a zero data retention (ZDR) arrangement with Anthropic. It has just won a contract to process therapists' session notes, and the lead developer expects to accept a health-data agreement online that afternoon.

The online route is the self-serve HIPAA configuration, where eligible organizations accept Anthropic's standard Business Associate Agreement (BAA) in the Claude Console. It isn't available to an organization with a ZDR arrangement.

To learn how the BAA applies to an organization with ZDR, the developer should read the HIPAA Implementation Guide at `https://trust.anthropic.com/resources` before sending any session notes. The two arrangements differ in kind: HIPAA readiness applies encryption, access controls and audit logging that protect health information throughout its lifecycle, rather than requiring immediate deletion. An organization that handles protected health information uses HIPAA readiness and does not also need ZDR.